# Briefing: Computer use, the Skills API, and the Files API reach general availability

**The announcement.** Anthropic announced that three parts of the Claude Platform had become generally available: computer use, which lets an agent operate software from screenshots; the Skills API, for uploading a team's own packaged instructions; and the Files API, which stores the documents an agent reads and writes. Computer use also gained a new browser use tool for agents that work in web applications. Anthropic's summary was that together they let developers build agents that operate software, apply a team's expertise, and return finished files.

**What changed at release.**
- The updated computer use tool lets Claude take several actions per turn. Previously it took one action per model call, so Anthropic says tasks now finish in fewer calls and less time.
- Computer use became eligible for HIPAA-regulated workloads under Anthropic's BAA (business associate agreement).
- The Files API gained automatic file expiration, 5x higher rate limits, and 1 TB of storage per organization.

**Where the tools were offered.** At the announcement, the computer use tool, the browser use tool, the Skills API, and the Files API were all available on the Claude Platform. Microsoft Foundry also offered the Skills API and the Files API. For Google Cloud's Vertex AI, Anthropic described the updated computer use and browser use tools as coming soon.

**For current users.** Anthropic said that existing beta integrations keep working while developers migrate.